**I keep my to-do list in Titan, and I believe Claude can both add tasks and tick them off with the Titan Email plugin. Have I got that right?**

You have. The Titan Email plugin, listed in the Claude marketplace, includes four task tools: `createTask`, `completeTask`, `getTaskList` and `getCompletedTasks`. Through Titan MCP, the integration that connects Claude to a Titan business email account, Claude can read your tasks, and creating and completing tasks are among the changes it can make. The listing describes this as Claude being able to "manage your to-do list." Availability depends on your Titan plan, which varies by provider.